`runner.streaming()` on a `BetaToolRunner` enables streaming in Claude's Java SDK. The tool runner is a beta helper that runs tools and manages the conversation for you. The method provides a `StreamResponse<BetaRawMessageStreamEvent>` for each turn, and every one of them has to be closed after use. Wrapping the stream in `try (stream)` takes care of the closing.

```java
for (StreamResponse<BetaRawMessageStreamEvent> stream : runner.streaming()) {
    try (stream) {
        stream.stream().forEach(event -> IO.println("event: " + event));
    }
}
```